**What's the HIPAA status of the Claude call that measures prompt size?**

*Beginner question. I'm learning which Claude Platform features have which data handling status, and I can't tell where the call that counts tokens sits for HIPAA.*

That call is token counting, and it is eligible for HIPAA readiness. The status applies to the `/v1/messages/count_tokens` endpoint, which accepts the same structured inputs as message creation and returns an estimate of the input tokens before you send the request.

HIPAA is one of two data handling statuses for this endpoint, and the two read differently. For HIPAA the status is simply eligible. For zero data retention (ZDR) the endpoint is also eligible, but restrictions apply to Covered Models.